Large configurations slow the loading of a Claude Code plugin, and deeply nested directories impact how long component discovery takes. Discovery is the step at Claude Code startup that looks for components in default paths and in custom paths declared in the manifest. For performance, authors are therefore told to keep configurations small and avoid deep nesting, and also to rely on default locations where possible rather than adding custom paths. This advice is the Performance entry in `component-patterns.md`, a reference of the plugin-structure skill in Anthropic's plugin-dev plugin, repository anthropics/claude-plugins-official.